The social-content-engine skill in Anthropic's small-business plugin attaches two warnings to the CSV of social posts it hands over in its worked example, which follows a fictional HVAC company called Okonkwo Mechanical. One warning is about publishing: "Nothing publishes until you import it and hit schedule." The other flags a row that reuses another channel's image in a different crop: the Jul 8 Facebook row uses the Instagram image, cropped to 1200×630. Both notes come before the owner imports the file into Buffer or Later.